A company has two Microsoft connections configured for Claude, one current and one left over from a pilot. The cloud administrator added label blocking to the current one and wonders whether the older one matters.

It does. In Claude Desktop on 3P (third-party), each Microsoft 365 connector is a `managedMcpServers` entry with `server` set to `microsoft365`, and `sensitivityLabels` lists the Purview labels whose files and email the connector refuses to read or change. For this to work, the entry's `tenantId` must be the tenant's GUID.

Any other Microsoft 365 entry that can reach the same tenant needs attention too. The administrator has two options for the pilot entry: give it the tenant GUID and the same `sensitivityLabels` list, or remove it. Devices should be updated first, since an older version blocks only files, or nothing.